A self-hosted Claude Managed Agents server directs model calls to the `anthropic` provider unless you choose another destination. The alternatives are `bedrock` for Amazon Bedrock, `vertex` for Google Cloud's Agent Platform, `foundry` for a Foundry resource, and `gateway` for a model gateway that receives calls at a URL you configure. To pick one of them, write the value in the `inference.provider` setting of the server's YAML settings file. The matching environment variable is named `CMA_INFERENCE__PROVIDER`.